**My repo isn't showing up when I try to add it to Claude Code Review, even when I search. Why?**

The "Add a repository" dialog shows only repositories that the Claude GitHub App has access to. If yours is neither listed nor found by searching, install the app. Look for Install GitHub App, whose location depends on what the dialog shows. With an empty list, it's a button in the dialog itself. When some repositories are listed, open the dialog's GitHub organization filter menu and find it at the bottom. Clicking it opens GitHub's install page in a new tab. The install requires an Owner of the GitHub organization.